**`batches_download_ui_visibility` and `batches_download_ui_enabled_workspace_ids`**

`batches_download_ui_visibility` is a Compliance API settings update that records a change to the organization's batches download UI visibility. Its `current_value` and `previous_value` are each `"all"`, `"none"`, `"selected"`, `"unspecified"` or null. `batches_download_ui_enabled_workspace_ids` is a distinct update type whose values are arrays of strings (or null) listing the workspace IDs enabled for the batches download UI. Both appear in the `updates` array of a `ClaudeOrganizationSettingsUpdated` activity returned by `GET /v1/compliance/activities`.